Access token privilege restriction is the topic in Model Context Protocol (MCP) authorization (specification version 2026-07-28) that deals with which tokens an MCP server accepts. The threat it addresses is specific: if an MCP server accepts access tokens that were issued for other resources, an attacker can gain unauthorized access to that server or otherwise compromise it.